**Publishing a Linked billing app with no new TXT record**

No new DNS TXT record is requested, and redirect URIs needn't share the homepage's domain, when one condition holds at publishing: the homepage and all non-local redirect URIs of the Linked billing app fall under domains that the organization proved earlier. Redirect URIs on `localhost`, `127.0.0.1` or `[::1]` are local and aren't counted. When the condition is met, publishing goes ahead without **Prove your domain**. The feature is part of Claude Platform OAuth (beta).